Naming the customer on a Claude API request is not enough to move the charge to them when an API key authenticates it. In Linked billing (Claude Platform OAuth, in beta), this case arises when `ANTHROPIC_API_KEY` is sent in place of a customer's OAuth access token. If `billing_policy` lacks `bill_to: "user_profile"`, the app's developer is the one Anthropic bills. The result is the same whether the request leaves out the customer header as well or includes it alone. That customer header is `anthropic-user-profile-id`.